**The Seven General Prohibitions and Performance Presentation**

The compliance skill in Anthropic's Claude for Financial Advisors plugin draws on the SEC Compliance Checklist for Client-Facing Content, which summarizes the rules as of July 2026. The checklist directs a reviewer to flag content that falls under any of the seven general prohibitions in Rule 206(4)-1(a), part of the SEC Marketing Rule.

The first three concern material facts. Prohibition one covers an untrue statement of a material fact, or the omission of a material fact necessary to make the statement not misleading. Prohibition two covers a material statement of fact that the adviser has no reasonable basis to believe it can substantiate upon SEC demand. The third reaches information reasonably likely to cause an untrue or misleading implication or inference about a material fact.

Prohibitions four to six share the standard "fair and balanced." The fourth flags discussion of potential benefits without fair and balanced treatment of material risks or limitations. The fifth flags references to specific investment advice that are not fair and balanced, such as cherry-picked winners. The sixth applies the same standard to including or excluding performance results and to presenting time periods. The seventh covers content that is otherwise materially misleading.

Performance advertising also has specific requirements in the checklist. Wherever gross performance appears, net performance must appear with at least equal prominence, over the same time period and with the same methodology. Performance of any portfolio or composite other than a private fund must include 1-, 5- and 10-year periods, or the portfolio's life if shorter. Each period gets equal prominence and ends no earlier than the most recent calendar year-end. Nothing may state or imply that the SEC has approved or reviewed a performance calculation.